Claude Sonnet 5.6, Claude Sonnet 5.5, and Claude Sonnet 5 each work with the browser use tool, the client toolset through which Claude reads and operates webpages in an application-run browser. All three are listed through the Messages API on Amazon Bedrock (bedrock-runtime), Claude Platform on AWS, and Microsoft Foundry (hosted on Azure), so Sonnet support is identical across those platforms.